**Memory instructions in a Claude Code subagent's markdown file**

Memory instructions written directly into a Claude Code subagent's markdown file lead the subagent to maintain its own knowledge base proactively. They work together with the `memory` frontmatter field, which provides the persistent directory and requires auto memory to be on. A typical instruction names what to record and asks for concise notes:

```markdown
Update your agent memory as you learn the team's preferences, project
constraints, and the reasons behind key decisions. This builds up
institutional knowledge across conversations. Write concise notes about
what you learned and why it matters.
```